**My CI script parses `ant beta:agents list --format yaml`. YAML output is stable across releases, so that's safe, right?**

That assumption doesn't hold for lists and streams. In the Anthropic CLI (`ant`), their `yaml` form changes in version 2.17.0, where it becomes one YAML list. A parser written against the earlier form would therefore get differently shaped input after an upgrade to 2.17.0.

Have scripts read lists and streams as `jsonl` instead:

```sh
ant beta:agents list --transform '{id,name,model}' --format jsonl
```

The `--transform` flag in this example is optional. It takes a GJSON path, a syntax for extracting fields from JSON, and applies it to each agent in the list. The change that protects your script from the 2.17.0 difference is replacing `--format yaml` with `--format jsonl`.